**Asserting `model` on every eval call**

`model`, read from the Claude API response and not from the request, tells an eval harness which model served the call. Look at it first on a smoke case, then assert it on each call that follows. A single kind of difference is allowed: documented resolution of an alias to its snapshot. Every other mismatch, a provider fallback or a capacity reroute for instance, should make the attempt fail loudly.